**Q: I've built on Zoom for a while, and my understanding is that webinar polls, surveys and branding changes all fall under the same classic write scope. Is that so?**

A: That's right. The classic OAuth scopes reference in the partner-built Zoom plugin, in Anthropic's knowledge-work-plugins repository, places them all under `webinar:write` and `webinar:write:admin`. The listed operations differ by item:

- **Polls:** create, update and delete.
- **Surveys:** update and delete; no create operation is listed.
- **Branding name tags:** create, update and delete.
- **Branding wallpaper:** upload and delete.
- **Branding virtual backgrounds:** upload, delete and set the default.

Examples of the API names are Create a webinar's poll, Update a webinar survey and Set webinar's default branding virtual background.